An administrator may want one plugin in a marketplace to be `required`, another `auto_install`, a third merely `available`, and a fourth `not_available`. Third-party (3P) deployments of Claude Desktop got this per-plugin control in v20.3155.1 on 2026-12-24. Terminal Claude Code and older app versions ignore such an entry, so every device needs updating beforehand. The choices go in the `plugins` of an `allowedPluginMarketplaces` entry whose `installationPreference` is `by_plugin`.